Tracing a federated token exchange in the Claude Compliance API feed raises three questions: which federation rule matched, which registered issuer applied, and which service account the caller asked to authenticate as. A `platform_federated_authentication` activity can answer them with `federation_rule_id`, `issuer_id` and `requested_service_account_id`, in that order. All three are optional and live inside the activity's optional `event_data` object:

```json
{
  "event_data": {
    "federation_rule_id": "fdrl_01HXZ4J2N8K5P7R9T3V6W1Y4M0",
    "issuer_id": "fdis_01HXZ4H5M3K8P1R7T9V2W6Y4N0",
    "requested_service_account_id": "svac_01HXZ4..."
  }
}
```